# Shared or Separate? Resource Boundaries Inside a Multiagent Session

Two boundaries matter when several agents work in one session of Claude Managed Agents (beta). In such a multiagent session, one agent acts as the coordinator and delegates tasks to the others, called subagents. Some resources belong to the whole session, and the rest belong to each agent individually.

| Resource | Scope |
|---|---|
| Container | One for all agents |
| Filesystem | One for all agents |
| Event stream and conversation history | One per thread |
| Model and system prompt | From each agent's own config |
| Tools, MCP servers and skills | From each agent's own config |

The unit of separation is the thread: a context-isolated event stream in which a single agent runs and keeps its own conversation history. A subagent's setup in its thread is determined by its own config, so a coordinator and a subagent defined with different models or tools each run with what they were given.

This split explains what delegation buys. Suppose a coordinator must compare six product manuals. It can hand each manual to a subagent, and the six threads run in parallel in the same container. Every one of them starts with a fresh context window, so no thread carries the reading of the other five. Only each subagent's report returns to the coordinator, whose context stays small however long the manuals are.

Isolation does not make a thread disposable. Threads are persistent, so a coordinator that notices a gap in the third report can send a follow-up to the subagent that wrote it. That subagent retains its prior turns and can answer with its earlier work still in its history.